**So I clicked Yes when a Claude Code survey asked to share my transcript, and I'm signed in through my company's Claude apps gateway. Where did it go? And my rating?**

The transcript stayed on your machine. In a Claude apps gateway deployment, choosing Yes on a survey's transcript-share prompt writes a local file under `~/.claude/feedback-bundles/` instead of uploading to Anthropic, so look in that directory to find it. Your rating wasn't sent to Anthropic either. While you're signed in to a gateway, the Claude Code CLI disables the Anthropic-bound rating upload together with its analytics streams.